**Question: My Python refusal handler for the Claude API prints "None" to users now and then. What's the safe way to write it?**

The `explanation` field can be `null`, so printing it directly shows "None". This pattern for the Anthropic Python SDK covers that case and a missing `stop_details` as well:

```python
client = anthropic.Anthropic()

response = client.messages.create(
    model="claude-opus-5-6",
    max_tokens=1024,
    messages=[
        {
            "role": "user",
            "content": "How do I prevent buffer overflows in C?",
        }
    ],
)

if response.stop_reason == "refusal":
    details = response.stop_details
    explanation = details.explanation if details else None
    print(explanation or "This request was declined.")
else:
    for block in response.content:
        if block.type == "text":
            print(block.text)
```

The `if details else None` check guards against an absent `stop_details`, and the `or` supplies default text when the explanation is null. Content gets read only in the `else` branch, and only from blocks whose `type` is `"text"`.